The latest code, the latest dependencies, and the right repos all have to be in place before a coding agent is ready to go, so starting its virtual machine (VM) is only part of the job. Scott Wu, CEO of Cognition, gave this as the reason that getting the VM ready quickly is "a really hard problem." Speaking with Anthropic, he said his company has rebuilt this piece many times: the VM sandboxing for its AI software engineer, Devin.